**System card contents for `claude-opus-5-6`**

Anthropic's system card covering Claude Opus 5.6 records two kinds of information about the model: its safety evaluations and its deployment decisions. The document is hosted on anthropic.com at https://www.anthropic.com/document/claude-opus-5-6-sonnet-5-6-system-card. It is separate from the launch announcement for Claude Opus 5.6, which is also on anthropic.com, and from the Claude Platform guides on prompting and migration for the model.